A working custom subagent in Claude Code needs two pieces of frontmatter: an identifier and a statement of when Claude should hand it a task. The identifier goes in `name`, and the delegation guidance goes in `description`; every other field is optional. When a hook reads `agent_type`, the value it sees is the `name`, for example `reviewer-v2`. That identifier must be unique, stay within 256 characters, and avoid the colon, which belongs to plugin-scoped forms like `my-plugin:reviewer`. The file that holds the definition doesn't need a matching filename.